**Q: I'm new to writing a browser driver for the Anthropic TypeScript SDK. What is my state report supposed to contain? And how do I tell the model that a native dialog popped up?**

For the beta browser toolset (`browser_toolset_20260801`), the `browserState(ctx)` function you pass to the constructor returns two things. The first is every open tab. The second is the state changes since the last report, drained from your queue: tabs that were opened and downloads, described by the generated `BetaBrowserStateChange` types.

Native dialogs also go into the state changes. None of the toolset's member tools answers a dialog, so for each one your driver dismisses, add an entry of this shape:

```ts
{ type: 'dialog_dismissed', kind, message }
```